**I'm an admin for our Claude Enterprise organization. What do we actually do to get Cowork and Claude Code on our own machines under the BAA? I've heard it starts with our Anthropic rep.**

That's right. On HIPAA-ready Claude Enterprise plans, coverage for local Claude Code and Claude Cowork under Anthropic's business associate agreement (BAA) is available on request to organizations that have an Anthropic account team. There are two steps. First, the organization asks its account team to make the HIPAA configuration available. Then the organization's Primary Owner applies it. Before that second step, know that the configuration applies to the whole organization and that the Primary Owner can't remove it.